So that the tables exist with the right types, Claude applies `claims-schema.sql` to `~/.claude/data/healthcare/fraud-detection/data-cache/corpus.duckdb` before loading a payer's claims for the anthropics/healthcare fraud-detection skill. CSV and Parquet data load through `CREATE TABLE claims AS SELECT … FROM read_csv('<glob>', …)`, while a SQL database loads through `INSERT INTO claims SELECT their_col AS claim_id, … FROM src.schema.table`. The LOAD-CLAIMS guide places this converter at `ingest/<payer>/ingest.sql`, with a `.js` version for X12 and FHIR.